Compliance API integrations built for production on Claude Platform involve decisions that are independent of the endpoints. One is the Activity Feed consumption pattern, either window polling over time ranges or cursor-driven incremental reads. Another is how the integration's output correlates with a security information and event management (SIEM) system. The last is where long-term copies of activity and content will live.